**Q: Which flag turns on outbound IPv6 for sandboxes installed with cma-sandboxes?**

None does. In the cma-sandboxes Helm chart from the anthropics/anthropic-cli repository, IPv6 egress (outbound traffic over IPv6) stays closed, and no setting opens it.

The chart does have egress values, such as `egress.clusterCIDRs` and `egress.clusterIsPrivate`, but neither enables IPv6. They feed a different check: the chart refuses to install while `egress.clusterCIDRs` is empty unless `egress.clusterIsPrivate` is true. Changing `platform` doesn't open IPv6 egress either. Guessing at a key name won't help, because `values.yaml` documents every setting the chart has and no IPv6 switch is among them. Plan your sandbox workloads on the basis that outbound IPv6 is unavailable.